After hearing that chat and Cowork will merge next week, a grant writer at a nonprofit starts copying months of Claude conversations into a document in case they vanish. She can stop. When a Claude Enterprise organization moves to unified Claude, the single experience that replaces the choice between chat and Cowork, users' chats, projects and session history carry over.

Her project for the spring funding round and the earlier conversations about it come along with the move. One detail matters if she works on several machines: sessions she ran locally stay on the computer where she ran them.

The move isn't open to every organization yet. Unified Claude isn't available for those using zero data retention for Claude Code, the HIPAA-ready configuration, or customer-managed encryption keys.